**Pre-launch checklist: a latency-sensitive chat product on the Claude API**

Work through these items before shipping a conversational application whose users notice time to first token (TTFT), the wait before a reply begins. The first four protect prompt caching, which lets the API skip reprocessing the opening part of a prompt (the prefix).

1. **Does stable content come first?** Material that never changes belongs at the start of the prompt, and whatever varies goes after it. If you moved content to get this order, the model now sees a different prompt, so run your eval (the test set that scores output quality) on the new arrangement.

2. **Is the configuration constant across a conversation?** Switching the model, altering the tool definitions or changing a request setting between calls can restart the cache. Choose these values up front and hold them steady until the conversation ends.

3. **Does history only grow?** Search the code for anything that modifies a message after it has been sent. An edit to earlier content can restart the cache, so new material should be appended and old material left as it was.

4. **Have you seen cache reads in real responses?** Tick this item from the usage data the API returns. Code that looks right is not evidence of a cache hit. If reads decline later and nothing explains it, Cache Diagnostics shows what changed.

5. **If you plan to use message threads, has someone decided on retention?** A message thread lets calls after a conversation's first send only their new messages. Threads come with data retention terms, and accepting them is your decision as the developer. Read the terms and record the choice before adopting a thread for speed.